**Client-side fallback chain on a stream: skipping an entry that fails**

The fallback chain is the ordered list of entries that the Claude SDKs' client-side refusal fallback middleware (beta) tries after a refusal. On streaming requests, an entry whose request fails is skipped, and the credit token that came with the refusal moves to the next entry. If no entry succeeds, the caller gets the refusal. Non-streaming requests treat a failed retry differently and by language: Python, TypeScript, and Java, for instance, raise the error.